After four years as a mobile developer, Tomás notices that nobody at his company has offered him a mentor or a growth plan. A rough performance review last month left him unsure how much of his path he can influence.

His questions match the subject of "DRI-ing Your Career", a webinar listed on claude.com for October 13, 2026. A DRI is a Directly Responsible Individual, and the session is about taking that role for one's own career. Its description names three themes: the power a person actually has to shape their career, how to build oneself when no one is offering to, and getting coachable enough to grow from the hard moments. The second theme speaks to the missing mentor and the third to the review. The speakers, Jean Hsu and Cate Huston, give their own views, not Anthropic's.